During a tidy-up week, an endpoint administrator at a university wants to modernize the key names in her Claude Desktop on 3P (third-party) configuration, replacing `coworkVmDiskSizeGB` with `workspaceVmDiskSizeGB` and `coworkEgressAllowedHosts` with `allowedEgressHosts`. Some lab computers are rarely switched on and lag behind on updates.

The order of work matters. She should first bring every device to Claude Desktop 19.28495.0 or later, and change to a newer key name only after that. On an earlier version, the newer name leaves that setting unset, and it can turn off other settings too, so the damage on a stale lab machine may reach beyond the renamed key. If she cannot confirm that all devices have updated, the safe course is to keep the earlier names: later versions still read them, and they have no end date.